# Worked Example: Reviewing a Cobrowse SDK Page That Fails in the Browser

Suppose a developer has added Zoom's Cobrowse SDK to a website and suspects that browser security rules are interfering with it. The Cobrowse SDK skill of the partner-built Zoom plugin, a Claude plugin found in Anthropic's knowledge-work-plugins repository on GitHub, has a "CORS and CSP" troubleshooting page for browser integrations. Its three items can be turned into questions for the review.

**Does the policy admit Zoom?** The developer opens the site's Content Security Policy, or CSP, which is the set of rules stating where the page may load content from. According to the plugin's guidance, the required Zoom domains should be allowed there.

**Can the SDK's code load?** Next the developer looks at the origins that deliver the SDK and scripts, an origin being the combination of scheme, host and port that identifies where a resource is served. The wording of this item is "avoid blocking SDK/script origins".

**Do framing and cross-origin rules permit the setup?** The last item is to "validate iframe embedding and cross-origin constraints". Here the developer examines any iframe, meaning a page embedded within another page, along with cross-origin rules such as CORS (Cross-Origin Resource Sharing), which determine whether one origin may access another's resources.

Because the checklist names no specific domains, the developer would turn to the two links it offers for further reading, "Get Started" and "Get Started (official)".